**How do I refer to one exact revision of a Terraform-managed Claude agent?** *We tweak its instructions often, and I need something fixed to point at.*

Use the `version` attribute, which the `anthropic_beta_agent` resource exports for pinning. In the Anthropic Terraform provider (in beta), that resource packages a model, a system prompt and tools into one Claude Managed Agents agent. Any change you apply publishes a new version of the agent on the server.

```hcl
resource "anthropic_beta_agent" "reviewer" {
  name        = "code-reviewer"
  description = "Reviews code changes."

  model = {
    id = "claude-opus-5-6"
  }

  system = "You review code and explain each finding briefly."
}

output "reviewer_version" {
  value = anthropic_beta_agent.reviewer.version
}
```

Editing `system`, `model` or the `tools` argument (omitted in this example) each counts as a change and produces a new version.